The Claude Compliance API delivers activity events across both Claude Enterprise and the Claude Platform. These events include user logins, admin actions and configuration changes. Anthropic says they give security teams a unified view of how Claude is used across the organization. Activity events are one of the API's two types of data; the other, conversation content, comes from Claude Enterprise.